Tom, a real estate agent, wants a comparison of several neighborhoods put together while he shows houses all afternoon. His habit with long jobs has been to leave a laptop open in the car and peek at it between appointments.

Claude Duet (research preview), a proactive agent he messages like a coworker, removes the need for that. It works on its own computer in the cloud, so the job can continue after Tom closes the app. When something is ready or needs his review, he receives a notification. For that to reach his phone, he has to turn on notifications, which is one of the steps in setting up Claude Duet. With them on, a message that Claude Duet posts in his main thread also shows up on his phone.